**Q: I'm inheriting a Linux host that runs a Claude Enterprise MCP tunnel under Docker Compose. What's sensitive in the deployment folder, and what should I back up?**

Focus on `data/`. It holds the proxy's TLS key and the tunnel's connect token. It also holds the certificate authority (CA) key, unless the deployment uses your own server certificate.

Protect the directory with your file-permission controls and your encryption-at-rest controls. Review who can use Docker on that host too, and treat Docker access as root access.

Keep an encrypted backup of `data/`. Renew that backup after each new CA and after each new token, so that it matches what the install currently uses.